# Worked example: `x-mcp-header` on a nested MCP tool parameter

MCP revision 2026-07-28 lets a server mark tool parameters for mirroring into HTTP headers on the Streamable HTTP transport. The server MAY place `x-mcp-header` in a parameter's schema within `inputSchema`, and the property's value completes the header name `Mcp-Param-{name}`. Consider this `inputSchema`:

```json
{
  "type": "object",
  "properties": {
    "target": {
      "type": "object",
      "properties": {
        "shard": { "type": "integer", "x-mcp-header": "Shard" }
      }
    },
    "weight": { "type": "number" },
    "tags": { "type": "array", "items": { "type": "string" } }
  }
}
```

**Is the annotation on `shard` valid?** Yes. The route from the root runs through `properties`, `target`, `properties` and `shard`, so each step uses a `properties` key, and nesting is allowed under that condition. Integer is also one of the three permitted types, along with string and boolean, provided the value lies in JavaScript's safe range of −2^53+1 to 2^53−1.

**What does the client send?** With arguments `{"target": {"shard": 42}}`, it reads the value at that exact path and adds `Mcp-Param-Shard: 42`. With `{"target": {}}`, nothing exists at the path, so the header is left off. A top-level `shard` key would not count either, since it sits at a different path.

**Could `weight` be annotated?** No, because parameters of type `number` are not permitted.

**Could the string inside `tags` be annotated?** No. Its path passes through `items`, and the chain MUST NOT cross any array keyword. The same ban covers `oneOf`, `anyOf`, `allOf`, `not`, `if`, `then`, `else` and `$ref`. An annotation in any of those places is invalid and makes the tool definition invalid too.